**Build or buy: detecting child safety violations in user content**

Suppose a product built on Anthropic's API lets people upload videos, generate images or message one another. Its developer can run detection for child safety on the product's own infrastructure, and there are two ways to get it. Building in-house yields custom classifiers shaped to the threats that the platform faces. Turning to a vendor or partner may be more practical for many teams, since multiple providers supply hash-matching along with text, image or video classifier solutions.